Whose request was it, and did it include an approved user profile ID? A platform offering Enterprise Frontier Safeguards (EFS) to its customers can ask both questions when a workspace with EFS enabled turns a request away. A missing approved ID is one listed cause, and traffic that the platform sends for itself is another, which is why such traffic should stay out of that workspace. Anthropic reports these refusals as 400 approval errors, `storage_not_approved` being one example.